Splitting a restaurant bill should be computed by real code, so the developer of a Ruby group-expenses app wants to give Claude a function with well-defined arguments. In the Anthropic Ruby SDK this is a tool, defined with two classes.

The first describes the input schema, meaning the fields the tool accepts. It subclasses `Anthropic::BaseModel` and declares each field with `required`. `Anthropic::InputSchema::EnumOf[...]` lists a fixed set of values. The second subclasses `Anthropic::BaseTool`, names the schema with `input_schema`, and implements `call`.

```ruby
class CalculatorInput < Anthropic::BaseModel
  required :lhs, Float
  required :rhs, Float
  required :operator, Anthropic::InputSchema::EnumOf[:+, :-, :*, :/]
end

class Calculator < Anthropic::BaseTool
  input_schema CalculatorInput

  def call(expr)
    case expr.operator
    when :+ then expr.lhs + expr.rhs
    when :- then expr.lhs - expr.rhs
    when :* then expr.lhs * expr.rhs
    when :/ then expr.lhs / expr.rhs
    else raise ArgumentError, "Unsupported operator: #{expr.operator}"
    end
  end
end
```

Inside `call`, the declared fields are read as methods, such as `expr.lhs`.